**Wouldn't Anthropic's Alice Fong keep all her finance reporting in one big Claude Cowork project so the memory is shared?**

She does the opposite. Fong, who works on Anthropic's corporate finance and strategy team, wrote in May 2026 that she keeps separate Claude Cowork projects for separate audiences: one for the monthly financial review and one for the board deck. Her reason is that the tone and conventions of the two differ, so the memory in each project differs too, and Claude generates content accordingly. A draft for the monthly review therefore draws on that project's memory, while board deck work draws on its own.